Cognition, an applied AI lab and the maker of Devin, a collaborative AI teammate for engineering teams, was an early user of the token-saving API updates Anthropic announced in March 2025 for Claude 3.7 Sonnet. Its co-founder and CEO, Scott Wu, said: "Prompt caching allows us to provide more context about the codebase to get higher quality results while reducing cost and latency." He added that cache-aware Input Tokens Per Minute (ITPM) limits, under which cache reads no longer counted toward that limit, helped Cognition increase throughput and get more out of its existing rate limits.